Gathering research, preparing launch material and answering questions about company data are the areas Firecrawl cofounder Eric Ciarla named when he said he would like to spread helpful workflows across the company. Separately, the team was working on making pull request testing more systematic. Anthropic's case study presents both as what comes next for Firecrawl's use of Claude Tag, Anthropic's agent for team channels.